**Channel only and Allow in Claude Tag**

Channel only and Allow are the two options of Claude Tag's "Allow Claude to respond to guests" setting under which Claude replies in Slack channels that include guests. With Channel only, Claude replies but runs with channel-only access while a guest is present. With Allow, Claude replies using the full access configured for it, as in any other channel. Neither is the default, which is Restrict. Claude Tag is Claude's Slack integration, in beta on Team and Enterprise plans.